Background noise, filler words and long pauses are the three audio problems that a user can ask Claude to deal with in a video or podcast recording. Filler words and long pauses are removed, while background noise is reduced with a feature named Studio Sound. These capabilities come from Descript, whose plugin in the Claude marketplace lets users direct its editor from Claude.